**Q: We're a Vue shop, and I figured the frontend-design plugin for Claude Code is only suggested for React projects. Should I skip it?**

You don't need to skip it on those grounds. The claude-automation-recommender skill, part of the claude-code-setup plugin in anthropics/claude-plugins-official, recommends frontend-design for the codebase signal "React/Vue/Angular", so Vue and Angular projects are covered along with React. frontend-design is an official Claude Code plugin for UI development. The skill's plugins reference describes its key features as "Production-grade UI, avoids generic aesthetics", and it is the only plugin listed in that reference's Frontend group. You can add it with:

```bash
/plugin install frontend-design
```